**Levels of the `effort` parameter (Claude Opus 5)**

The `effort` parameter, which sets how much Claude Opus 5 thinks before answering, accepts five levels: `low`, `medium`, `high`, `xhigh` and `max`. The name `xhigh` stands for extra high. The default level is `high`. A level is passed inside `output_config`, as in this argument to the Python SDK's `client.messages.create`:

```python
output_config={"effort": "xhigh"},
```